### Reopening a reclaimed Claude Code cloud session

Reopening a Claude Code cloud session from claude.ai/code after its VM was reclaimed in an Anthropic-hosted environment provisions a fresh VM. The reopened session gets back:

- your conversation history
- tracking of MCP tasks that are still running on a connector

It does not get back other background work that was running or pending, nor any files that lived only on the reclaimed VM.